Someone who manages a Slack workspace but has never signed up for Claude can still approve the app that a colleague needs for Claude Tag. No Claude account is needed for that approval, because the rest of the setup does not fall to the Slack admin. The colleague setting up Claude Tag completes it in the Claude console. The item the admin approves in Slack is the Claude app.